**Q:** Claude Code reports `Could not resolve gateway host` on one of our Claude for Government devices. Is that a typo problem or a network problem?

**A:** It can be either. This message, or another connection error for the address shown, likely means that the value of `forceLoginGatewayUrl` in the managed settings is not your Claude for Government gateway address, or that the device cannot reach that address. Compare the displayed address with your gateway address, which has the form `https://<claude-for-government-host>/gateway-api`, and correct it if it differs. If it is right, restore the device's route to the gateway over HTTPS on port 443. Restart the Claude Code command-line tool after either fix. Claude Code is in early access in Claude for Government.